**Annotated prompt: a later session of a Claude agent building a web app**

The prompt below opens a fresh context window partway through a multi-window task on a current Claude model. Earlier sessions left `progress.txt` (freeform notes) and `tests.json` (structured test status) in the working directory.

```text
[1] Call pwd; you can only read and write files in this directory.
[2] Review progress.txt, tests.json, and the git logs.
[3] Manually run through a fundamental integration test before moving on to
    implementing new features.
[4] Keep track of your progress, work incrementally, and complete each
    component efficiently before moving on.
[5] Verify UI changes with the browser use tool.
[6] This is a very long task, so it may be beneficial to plan out your work clearly. It's
    encouraged to spend your entire output context working on the task - just make sure you
    don't run out of context with significant uncommitted work. Continue working
    systematically until you have completed this task.
```

**Lines 1 to 3** are the prescriptive startup sequence that Anthropic recommends for a new window. The first confines reading and writing to one directory, the second points Claude at its records, and the third places a basic integration check ahead of any new feature.

**Line 4** states the working style outright. Progress tracking, incremental work and finishing components before starting others are all things to request explicitly.

**Line 5** assumes that the harness provides the browser use tool. The computer use tool or a browser automation MCP server can fill the same role. Such tools grow in importance with task length, since nobody is giving continuous feedback and Claude has to verify correctness itself.

**Line 6** is Anthropic's sample text for very long tasks. It invites full use of the output context, and its single caution concerns significant work still uncommitted when the context runs out.